**My CLAUDE.md says "follow best practices for API routes," but Claude Code's results don't match what I had in mind. What am I doing wrong?**

The rule is too vague, which is why most CLAUDE.md rules fail. If you can't check whether an instruction was followed, Claude can't check it either, and "best practices" gives neither of you anything definite to verify.

Rewrite it to be specific and checkable:

- Vague: "Follow best practices for API routes."
- Specific: "Put new API routes in src/api/handlers, one per file."

With the second wording, you can look at the result and tell immediately whether each new route is in that directory and has its own file. Hold every rule in CLAUDE.md to the same bar: someone should be able to inspect the outcome and say whether the rule was met.